**Q: I've got my list of Zoom Mail endpoints picked out, but how do I work out which permissions my app has to request for them?**

Look them up one operation at a time. The Mail reference in the Zoom plugin (the partner-built Claude plugin in Anthropic's knowledge-work-plugins repository) notes that scope names, the permissions an app requests, are defined per operation in the Zoom Mail API and are frequently granular. It advises checking the Zoom API Hub operation page for the exact scopes before implementation.

The endpoint tables in the plugin's `references/mail.md` show method, endpoint, summary and operation ID, with no scope column. If your app calls `list_emails` and `send_email`, open the API Hub page for each of those two operations and take the scopes from there.